# How to Set Up the Zoom Plugin's Express.js Webhook Server

The Zoom plugin sits in the partner-built folder of Anthropic's knowledge-work-plugins GitHub repository. Its rest-api skill contains an example file, webhook-server.md, that describes a production-ready Express.js server for receiving Zoom webhook events. The server performs two checks: CRC (Challenge-Response Check) validation and HMAC signature verification. Readers who want comprehensive webhook documentation are directed to the webhooks skill.

**Step 1. Install the dependencies.**

```bash
npm install express body-parser crypto
```

**Step 2. Supply the secret.** Copy the webhook secret token from the Feature page of the Zoom app and set it as the environment variable `ZOOM_WEBHOOK_SECRET`. The code loads it into the constant `WEBHOOK_SECRET_TOKEN`.

**Step 3. Write the server.** It parses JSON bodies, exposes `POST /webhook` and listens on port 3000.

```javascript
const express = require('express');
const crypto = require('crypto');
const app = express();

const WEBHOOK_SECRET_TOKEN = process.env.ZOOM_WEBHOOK_SECRET;

app.use(express.json());

app.post('/webhook', (req, res) => {
  const { event, payload } = req.body;

  if (event === 'endpoint.url_validation') {
    return handleCRC(req, res);
  }

  if (!verifySignature(req)) {
    console.error('Invalid signature');
    return res.status(401).send('Unauthorized');
  }

  handleEvent(event, payload);

  res.status(200).send();
});

app.listen(3000, () => {
  console.log('Webhook server running on port 3000');
});
```

**Step 4. Note the order of the checks.** A request whose event is `endpoint.url_validation` goes to `handleCRC` straight away, ahead of any signature check. Every other event must pass `verifySignature`, and a request with an invalid signature receives a 401 with the text "Unauthorized". A verified event is passed to `handleEvent(event, payload)`, after which the handler replies with status 200. The three helper functions are defined separately in the same example file.